**The grant-rfp-writer skill on lost bids**

The grant-rfp-writer skill in Anthropic's Small Business plugin holds that "Losses are more instructive than wins." Its illustration is a debrief, the feedback on a submission, reporting that the past performance section scored 12 of 40. A result like that tells the applicant exactly what to rebuild. The skill adds that most organizations file the loss and never read it again.